Approach B (Visual Estimation) in the pdf skill's FORMS.md, in the anthropics/skills repository, has Claude examine a zoomed crop of the page image for each form field and determine precise coordinates from it. Three things are to be identified: the exact pixel where the entry area begins, after the label; where the entry area ends, before the next field or the edge; and the top and bottom of the entry line or box.